A retailer's app labels two returns policies by number before sending them to Claude, and a reply comes back opening with "I'm assuming Text 2 is the new policy." The developer is puzzled, since she did mark both documents.

Her labels are XML tags, names in angle brackets that wrap parts of a prompt on Claude Platform, but she named them `<text_1>` and `<text_2>`. Such tags show Claude where each policy starts and ends. They say nothing about which policy is new, so Claude still has to guess. Here the new policy really was in `<text_2>`, so the guess was correct, but the next guess might be wrong. Renaming the tags for their contents supplies the missing information:

```python
prompt = f"""<old_policy>
{old_policy}
</old_policy>

<new_policy>
{new_policy}
</new_policy>"""
```

In this Python string, the names themselves tell Claude which policy is old and which is new.